The `customized_ui/` directory supplies four of the required headers in the Zoom plugin's Windows Custom UI example for the Zoom Meeting SDK (anthropics/knowledge-work-plugins). The comments below show what each one provides. The example includes them alongside `windows.h`, `cstdint`, `zoom_sdk.h` and `meeting_service_interface.h`.

```cpp
#include <windows.h>
#include <cstdint>
#include <zoom_sdk.h>
#include <customized_ui/zoom_customized_ui.h>          // CreateCustomizedUIMgr()
#include <customized_ui/customized_ui_mgr.h>           // ICustomizedUIMgr, ICustomizedUIMgrEvent
#include <customized_ui/customized_video_container.h>   // ICustomizedVideoContainer, elements
#include <customized_ui/customized_share_render.h>      // ICustomizedShareRender
#include <meeting_service_interface.h>
```